The example server in the mcp-builder skill's guide to v2 of the MCP (Model Context Protocol) TypeScript SDK opens with five import statements. `createMcpExpressApp` comes from the Express package, `toNodeHandler` from the Node package, `createMcpHandler` and `McpServer` from the main server package, `serveStdio` from that package's `/stdio` path, and the Zod schema library from `zod/v4`. The skill is published in Anthropic's anthropics/skills repository.

```typescript
import { createMcpExpressApp } from "@modelcontextprotocol/express";
import { toNodeHandler } from "@modelcontextprotocol/node";
import { createMcpHandler, McpServer } from "@modelcontextprotocol/server";
import { serveStdio } from "@modelcontextprotocol/server/stdio";
import * as z from "zod/v4";
```